An account manager at an aerospace fastener supplier hears that out-of-tolerance parts shipped yesterday. Engineering wants a few days to understand the cause before anyone contacts the customer, and he is unsure whether waiting is safe.

The `ncr-writeup` skill in Anthropic's Claude for Manufacturing plugin warns about this delay. It calls a nonconforming part that reached a customer an escape, and says an escape usually starts a contractual notification window, often 24 to 48 hours in automotive and aerospace. In the skill's words, "Missing that window is a bigger problem than the defect itself." It separates the two: a defect is a quality event, while a missed notification is a breach, and the breach is what costs an approved-supplier status. The 24 to 48 hours is only a common range; where the contractual window is unknown, the skill tells Claude not to guess one.